An environmental consultant is tired of working through menus in desktop mapping software for every routine job. He asks whether he could state the result he wants and have it carried out. GIS Cloud's listing in the Claude marketplace addresses this. The listing calls GIS Cloud "an AI-native, cloud GIS platform," where GIS means geographic information system. According to the listing, instead of clicking through a desktop GIS, the user describes what they want and Claude does it across their whole GIS Cloud account. The scope it claims is the full lifecycle, from field data capture to maps, analysis, apps and reports. For the consultant, that means a request about collecting site data and a request about the final report both go to Claude in plain words and act on the same account.